**If I choose quick start in legal-builder-hub, I'm stuck with those settings unless I reinstall the plugin, right?**

That's mistaken; no reinstall is involved. On the quick start path, the cold-start-interview skill of the `legal-builder-hub` plugin tells Claude to ask only for your role and practice area(s), then write the config with `[DEFAULT]` markers on everything else. You can begin browsing and installing right away and revise the defaults later with either command:

```
/legal-builder-hub:cold-start-interview --full
/legal-builder-hub:cold-start-interview --redo <section>
```

The first runs the whole interview. The second re-does one part only, the one you name in place of `<section>`.